**My MindMeister workspace is getting cluttered. I believe the MCP server can manage folders as well as maps. Correct?**

Correct. The MindMeister MCP server, which lets an authorized AI assistant such as Claude work in a MindMeister workspace, includes five folder tools:

```
mm_folders_create
mm_folders_delete
mm_folders_list
mm_folders_move
mm_folders_rename
```

As the names indicate, the assistant has tools to create, delete, list, move and rename folders. These sit alongside the map tools, among them `mm_maps_move` and `mm_maps_list`, in the tool list that MindMeister publishes for its plugin on the Claude marketplace.